Log templates, the sources checklist, privilege-formation requirements and the detailed intake for an internal investigation are not spelled out in the `investigation-open` skill of Anthropic's claude-for-legal `employment-legal` plugin. That skill instead directs Claude to load a separate reference skill before any substantive work begins. All four items live in that reference skill, which is named `internal-investigation`.